Within a week, an upgrade from pay-as-you-go to a committed Vercel plan had closed, because the money came from a recently expanded Anthropic commitment and was already approved. The buyer, per Anthropic's September 23, 2026 article, was CodeRabbit. "The value for us is flexibility: backing the tools our engineers trust with a budget we've already approved," said Blair Pierson, its Head of Global Partnerships. Pierson added that the same value can be passed to CodeRabbit's customers on the channel where it bought the plan, Claude Marketplace.